**Can `model` and `messages` sit at the top level of each batch item?**

*I'm moving a loop of `client.messages.create()` calls into a Message Batch with the Anthropic TypeScript SDK. My plan was to push each request object straight into `requests`. Fine?*

Not quite: each request needs a small wrapper. An entry in the `requests` array is an object with two fields. `custom_id` is an identifier that you choose for that request. `params` holds the request itself, exactly as you'd write it for the standard Messages API. So your existing objects keep their shape and move one level down, under `params`:

```typescript
const batch = await client.messages.batches.create({
  requests: [
    {
      custom_id: "my-first-request",
      params: {
        model: "claude-opus-5-6",
        max_tokens: 1024,
        messages: [{ role: "user", content: "Hello, world" }]
      }
    }
  ]
});
```

Add one such object per request, each with its own `custom_id` and `params`.